An IT consultant, Helga, sets up Claude Code for several clients, and each keeps its plugin catalog somewhere different: GitHub, another git server, a web address, a shared disk, or nowhere yet. She wants one method for all of them.

The `extraKnownMarketplaces` setting registers plugin marketplaces, and each entry's `source` object takes one of six types:

- `github`: a GitHub repository, with `repo`
- `git`: a git repository, with `url`
- `url`: a direct URL to a `marketplace.json` file, with `url`
- `file`: a local path to a `marketplace.json` file, with `path`
- `directory`: a local filesystem path, with `path`
- `settings`: an inline marketplace in the settings file, with `name` and `plugins`

For the client whose `marketplace.json` sits on disk, she writes:

```json
{
  "extraKnownMarketplaces": {
    "client-tools": {
      "source": {
        "source": "file",
        "path": "/opt/client/marketplace.json"
      }
    }
  }
}
```